**Q: My chat app keeps thinking off and drops effort from `high` to `low` for easy follow-up turns. `low` is a valid level, so why does the Claude API reject it?**

The level is fine, but the change is not. Some Claude models limit effort while thinking is off (via `"disabled"` or `"between_tools"`), and on those, switching effort partway through a conversation returns a 400:

```text
messages.N: output_config.effort 'low' differs from the 'high' in effect before it; effort cannot change when thinking is disabled on this model. Use effort 'high', or enable thinking.
```

The `messages.N` prefix gives the position of the message that introduced the new level. Hold a single level, `high` or below, or move to adaptive thinking if you want effort to vary between turns.